**Retry limits for MCP webhook deliveries**

Webhook retries in SEP-3415 (MCP Events Extension, 2026-10-05) are bounded. Servers SHOULD cap both the number of attempts and the elapsed retry window, for example 3 to 5 attempts over no more than 10 to 15 minutes, and SHOULD NOT retry indefinitely. Time during which delivery is suspended pauses the window instead of consuming it. Once an event runs out of retries, the server abandons it for the purposes of the cursor watermark, the client's safe resume position. Cursor replay can recover the event where the upstream is durable.